The closing of the `/ramp` walkthrough, the student onboarding skill in the legal-clinic plugin of Anthropic's claude-for-legal repository, recaps the practice work: "You've run an intake, drafted a document, and built a research roadmap." It adds that the first real case will feel similar, except that the client is real and the professor is reading the student's work. The last line points to the one-page reference card:

```
/ramp --card
```